**Where each field of an MCP tool definition comes from**

Claude reads a JSON tool definition like the one below, showing its main parts. To change a field, a developer using the MCP Python SDK edits the matching part of the Python function. The value of `description` comes from the docstring, `inputSchema` comes from the inputs with their type hints, and `name` is the function's own name.

```json
{
  "name": "find_available_rooms",
  "description": "Find rooms that are available for one hour and seat enough people.",
  "inputSchema": {
    "properties": {
      "day": {"format": "date", "type": "string"},
      "hour": {"type": "integer"},
      "people": {"default": 1, "type": "integer"}
    }
  }
}
```